**Reading color codes on Canopy issues**

Terracotta #BC6C25 marks both bugs and the Highest priority; green #40916C marks stories and Medium; blue #2196F3 marks tasks and Low; gray #8896A6 marks sub-tasks and Lowest. Two colors are not shared between the lists: purple #9B59B6 is for epics, chosen to be visually distinct, and amber #E9C46A is for High priority. This mapping of issue types and priorities is defined for Canopy, a JIRA-like project management app, in `prompts/canopy/BUILD_PLAN.md` of the archived repository anthropics/riv2025-long-horizon-coding-agent-demo.